**The `.claude/skills/` folder in Claude Tag**

The `.claude/skills/` folder holds a repository's skills, and Claude Tag loads them when it clones that GitHub repository into a session. From then on, Claude can use those skills in the Slack thread's work. Their availability depends on the repository being present: they apply in sessions that have the repository.